**Finding out which error a settings update hit**

Five of the error codes listed for updating default Claude Code managed settings share HTTP status 400, so the status alone does not tell them apart. The specific code sits in the response body, at `error.details.error_code`. Error handling for `POST /v1/organizations/claude_code/managed_settings/rbac_group_default` should also allow for the Claude API's general HTTP errors, which any method can return. This endpoint is in beta and restricted to Claude Enterprise organizations.